Three platforms offer Claude's OpenTelemetry export as a stable feature: the Claude API, Claude Platform on AWS, and Claude Models on Google Cloud (Anthropic managed). Access to destinations, the settings that route spans to an observability platform, varies by cloud. On AWS, you sign in to the Claude Console through the AWS Console. On Google Cloud, the IAM role is what counts: `roles/claude.admin` can open the Console and add and change destinations, and `roles/claude.user` can view them with the API.